A firm's legal technologist is tracing which component decides where a finished review gets saved, and which one approves looking at other clients' folders. He starts with the matter-workspace skill in Anthropic's claude-for-legal product-legal plugin, the thin file-management layer that keeps each engagement, or matter, separate. It makes neither decision.

The skill does not auto-route outputs. The substantive skill, the one doing the legal work, decides where to write. Matter-workspace tells it which folder is active, not what to put in it. The skill also does not decide whether cross-matter access is appropriate. It reads the `Cross-matter context:` flag in the practice-level CLAUDE.md, which is `off` by default, and obeys it. To trace a saved file, he looks at the substantive skill and the `Active matter:` line. For cross-matter access, he checks that flag.